**I'm new to the Python Agent SDK. What does a hook function look like, and what do I return if I only want to log which tools Claude uses?**

Write it as an async function that takes three arguments (`input_data`, `tool_use_id` and `context`) and returns a dict. For a tool event, `input_data["tool_name"]` tells you which tool is involved and `input_data["tool_input"]` holds its parameters. A hook that has nothing to decide, such as a logger, returns an empty dict:

```python
from typing import Any
from claude_agent_sdk import HookContext


async def log_tool_use(
    input_data: dict[str, Any], tool_use_id: str | None, context: HookContext
) -> dict[str, Any]:
    print(f"Tool used: {input_data.get('tool_name')}")
    return {}
```

Note that `tool_use_id` is typed `str | None`, so it can be `None`.